**My subagents send back rambling prose that's hard to merge. How does Anthropic's orchestration mode example get structured results?**

It gives every subagent a custom tool, `report_findings`, so results arrive as JSON. The example builds parallel fan-out on the Claude API, and this tool's description tells a subagent to call it exactly once, after finishing its investigation, and that the call ends its task. Two fields are required. `summary` holds two or three sentences of synthesis, and `findings` is an array of objects. Each object needs a one-sentence `claim`, `evidence` showing how it was verified (file, line or command output), and a `severity` of `high`, `medium`, `low` or `info`. An input could look like this:

```json
{
  "summary": "The module defines one recursive function. It prints a result when run.",
  "findings": [
    {
      "claim": "fib is implemented recursively.",
      "evidence": "sample.py, line 2",
      "severity": "info"
    }
  ]
}
```